`process_query` is the method in the Python "Build an MCP client" tutorial (MCP Python SDK 2.4.0 or higher) that answers a user's query with Claude and the tools of a Model Context Protocol server. It appends the query to `self.messages`, then calls the Messages API once per pass of a loop. `MAX_TOOL_TURNS` is 10; if Claude is still requesting tools at that limit, the method stops and reports "[Stopped after 10 tool-use turns]". `ANTHROPIC_MODEL` is `claude-haiku-5-5`.

```python
self.messages.append({"role": "user", "content": query})

for turn in range(MAX_TOOL_TURNS + 1):
    response = self.anthropic.messages.create(
        model=ANTHROPIC_MODEL,
        max_tokens=MAX_TOKENS,
        system=SYSTEM_PROMPT,
        messages=self.messages,
        tools=self.tools,
    )
```